**I've run our data protection program on Zscaler for years. What would connecting it to Claude add?**

It brings Claude data into the workflows you already use. With the Claude Compliance API integration, Zscaler Data Security and DLP (data loss prevention) workflows help administrators strengthen their data protection programs through detailed analysis of organizational data and activity logs extracted from Claude. The result is faster enforcement actions to prevent data loss across multiple exfiltration channels, meaning the routes by which data can leave an organization.

The Compliance API serves Claude Enterprise plans and Claude Platform customers. For Claude Platform, it provides activity feed events but not prompts or model responses. The Zscaler setup guide covers the connection.